**Q: Can someone decode this line? It's from Anthropic's Python example client for Claude Managed Agents sessions with async tools.**

```python
if any(handle(event) for event in itertools.chain(history, stream)):
    return
```

It is the turn loop. `handle(event)` processes one event and returns True when that event ends the turn. `itertools.chain` feeds it `history` (the session's earlier events, from `events.list`) first and the live `stream` second. `any` stops at the first True, so the function returns at the first turn-ending event and reads no further.

Repeats are filtered at the top of the handler with `seen`, a set of event IDs:

```python
def handle(event) -> bool:
    """Return True when the turn is over."""
    if event.id in seen:
        return False
    seen.add(event.id)
```

An event that was already handled returns False and triggers no action. If the stream runs out with no True, the client reconnects.